Reading from and writing to the general ledger, meaning the master record of every business transaction, was the capability added for Claude users on December 8, 2026. The existing QuickBooks connector handles reports, invoicing, and payroll lookups. Ledger access came with the newer QuickBooks in Claude plugin, developed by Anthropic with Intuit.